**Where an `elst_` ID goes**

An ID with the prefix `elst_` identifies one version of an eligibility list in the Claude API, meaning one fixed set of organizations that Anthropic has determined meet a policy's definition. To read that version, a platform approved by Anthropic places the ID in the URL path after `/v1/user_profiles/eligibility_lists/` and sends a GET request to the beta Get Eligibility List endpoint. That path segment, a string and the endpoint's sole path parameter, is called `eligibility_list_id`.